**My team deploys Claude on Microsoft Foundry, not the direct API. Can we keep thinking valid through compaction there, and which header do we send?**

Yes. Compaction with preserved thinking, where thinking blocks in the turns you keep after an API-written summary can remain valid, is available on Microsoft Foundry in beta. The beta header is `compact-2026-09-04`. The feature has beta status on all five platforms that offer it:

- Claude API
- Amazon Bedrock
- Claude Platform on AWS
- Claude Models on Google Cloud (Google managed)
- Microsoft Foundry

You also need a supported model, such as `claude-opus-5-6`, `claude-sonnet-5-6` or `claude-haiku-5-5`.